Organization users and organization developers on Claude Platform get no inherited access to the additional workspaces that an organization creates. Each such member must be added explicitly, one workspace at a time. The default workspace, which every organization has, works another way: it keeps no member list of its own, and access to it follows each member's organization role.